To find and measure the edits that invalidate earlier `thinking` blocks in a Claude API integration, a developer needs Python 3 and no extra packages. Comparing captured requests needs no credentials; only the live modes of the probe tool do, and no credential is ever printed by either tool. The preserved-thinking migration workflow, which targets models like Claude Fable 5.2 whose thinking signatures record the prior conversation, supplies these tools in `shared/preserved-thinking-migration/` as `prefix_diff.py` and `drop_block_probe.py`.